# Code review: a bash script that deletes a Code Artifact

The script under review calls the Delete Code Artifact endpoint of the Claude Compliance API, which permanently and irreversibly deletes a Code Artifact, and prints the ID that comes back.

```bash
curl https://api.anthropic.com/v1/compliance/apps/code/artifacts/$ARTIFACT_ID \
    -X DELETE \
    -H 'anthropic-version: 2026-10-21' \
    -H "Authorization: Bearer $ANTHROPIC_COMPLIANCE_API_KEY" \
  | jq -r '.id'
```

**The request is correct.** It uses the `DELETE` method, places the Artifact ID at the end of the path, sets `anthropic-version` to `2026-10-21`, and passes the compliance API key as a Bearer token in `Authorization`.

**Change requested: stop reading `id`.** A 200 response looks like this:

```json
{
  "code_artifact_id": "cart_xyz789",
  "id": "cart_xyz789",
  "type": "code_artifact_deleted"
}
```

The `id` field is deprecated. Its replacement is `code_artifact_id`, the ID of the Artifact that was deleted. Since `id` always has the same value, the switch does not alter the script's output.

**Change requested: check `type`.** The script prints a field without confirming what kind of response arrived. On success, `type` is the constant string `"code_artifact_deleted"`, which confirms the deletion. Both changes fit in the filter:

```bash
jq -r 'select(.type == "code_artifact_deleted") | .code_artifact_id'
```

**Comment: running it twice.** If someone reruns the script with an ID that was already deleted, the endpoint answers 404 instead of the body above. The revised filter prints an ID only for the success object, but the script should still inspect the HTTP status so that the operator learns why nothing was printed.